Three engineers on a reporting team argue over which Claude model copes best when a document has nothing to extract for a field. Each has an opinion, and their manager wants a number.

An eval supplies one by grading each model on the same cases. In the Claude Academy demo recorded in August 2026, an LLM judge, a second model that checks answers, first ran on 10 missing-risk cases: project reports with no risk section, where the expected answer is `null`. Across three models that made 30 answers. Claude Haiku 4.5 got 5 correct and 5 incorrect, while Claude Sonnet 5 and Claude Opus 5 each got 10 of 10. No verdict was `unknown`, and the judge agreed with the code grader on all 30. Results will differ on newer models, and the team should build cases from its own real documents.